Five speed ideas sit on a whiteboard at a home-repair estimating startup, ranked by how exciting they sound. The Claude API tool that drafts the estimates has no eval, so nothing would catch a change that makes its answers worse.

Without that test, the useful ranking is by risk to the answers. `/claude-api latency-optimize` lists first the options least likely to change what the model returns, and marks the ones that most need a quality check. The team can then put its limited checking time where the marks are.

A place at the top of the list is not a guarantee. None of the options is safe unchecked, and that includes caching, streaming and limits, because every workload differs. A change described as adding no cost adds no dollars; it may still alter the estimates until an eval shows otherwise.